Usage figures for a Claude API organization can show how many input and output tokens were consumed without showing how the requests are put together. Whether every call carries every tool, or whether PDFs enter the context at full size, is visible only where the application assembles its requests. A cost profile therefore includes a read of the request-building code even for teams that have Usage and Cost Analytics API reports. For teams lacking a credential, or with traffic on a cloud platform outside the reports' coverage, that same code read supplies an estimated token profile in place of a measured one.